`build-zoom-video-sdk-app`, a skill in the partner-built Zoom plugin in Anthropic's knowledge-work-plugins repository, describes itself as background reference for fully custom video-session products, meaning custom video experiences powered by Zoom's infrastructure. It also says when another skill should come first: if the boundary between the Zoom Meeting SDK and the Zoom Video SDK is still unclear, it says to prefer `plan-zoom-product`.